**Q: Why would a database layer matter for Claude's thinking blocks? It just saves and loads chats.**

Loading is where it can matter. Preserved thinking requires the `system` prompt, `tools` array and `messages` array that precede a `thinking` block to come back exactly as they were sent. Persistence and resume code re-reads a conversation from a store and re-renders it, and a lossy round trip through your own message types can change those parts between two requests. Process restarts and deploys can touch them too. On a model that enforces the check, such as Claude Fable 5.2, the default result of a mismatch is a 400. Include save, resume, restart and deploy paths in the scope of a preserved-thinking migration alongside the request builder.